Suppose a timing table shows seconds per call for Claude API conversations that should upload only new messages after the opening call. Without more, nobody can tell how often the full history was quietly resent. The missing column is the number of large requests after each conversation's first, counted from request bytes. It belongs next to each timing because message threads can fail without raising an error.